**The install step for Anthropic SDK tracing, in two parts**

The install step of OpenTelemetry setup for the Anthropic SDK has a part for everyone and a conditional part. All applications install the Anthropic SDK or upgrade it to the latest version. Applications that don't use the OpenTelemetry SDK yet also install it together with a console exporter. An exporter is the component that sends spans out of the application, and the console exporter's purpose is to print them, which makes spans visible before an observability platform is connected.